**Both buckets can be receiving writes at once**

Right after you save a new storage selection, fresh Sealed Safety Data may still be headed for the Amazon S3 bucket you just replaced, and activity in the replacement doesn't mean that has stopped. This lag is part of changing buckets in Enterprise Frontier Safeguards (EFS), which is in beta on Claude Platform. Deleting the former bucket too soon risks losing new data, and so does revoking Anthropic's access to it too soon. Hold on to both after the switch.